**Listing a release artifact from GitHub or GitLab**

A server file attached to a GitHub or GitLab release, such as `image-processor.mcpb`, is registered by its download URL, which goes in the `identifier` field. Those two release hosts are the ones the MCP Registry currently supports for this kind of package while the registry is in preview. In the server's `server.json`, the package type for such artifacts is MCPB, written as `mcpb`:

```json
"packages": [
  {
    "registryType": "mcpb",
    "identifier": "https://github.com/username/image-processor-mcp/releases/download/v1.0.0/image-processor.mcpb",
    "fileSha256": "fe333e598595000ae021bd27117db32ec69af6987f507ba7a63c90638ff633ce",
    "transport": {
      "type": "stdio"
    }
  }
]
```